Keiko wants to test Claude with one product team before the other four hundred people in the Slack workspace hear about it. She worries that going live will message everyone.

It will unless she changes one setting. The Launch step of Claude Tag, the Claude that works in Slack on Team and Enterprise plans, has a toggle named `Let members know they can now tag Claude`. With it on, Claude Tag sends each member a direct message saying it's available. Those messages don't count toward billing.

The toggle is on by default, so Keiko turns it off before pressing `Launch Claude Tag`, and keeps it off until the pilot channel is running well and she wants wider adoption. This decision doesn't come up when a whole Slack Enterprise Grid was paired.